**Q: Checking before I show this to my team: in the design-critique skill's report template, usability problems get a severity rating but the consistency table has no such column. Right?**

Right. In the output template of the design-critique skill, from Anthropic's Design plugin, usability findings go in a table with the columns Finding, Severity and Recommendation. Severity is Critical (red), Moderate (yellow) or Minor (green):

```markdown
| Finding | Severity | Recommendation |
|---|---|---|
| [Issue] | 🔴 Critical / 🟡 Moderate / 🟢 Minor | [Fix] |
```

Consistency issues use a different table with the columns Element, Issue and Recommendation, where the element is something like typography, spacing or color:

```markdown
| Element | Issue | Recommendation |
|---|---|---|
| [Typography/spacing/color] | [Inconsistency] | [Fix] |
```